When materials are still missing from a counterparty in an M&A deal, a document request, or DRL, is the means of chasing them down. Claude can create such requests in a DealCentre AI deal by way of a connector on the Claude marketplace, the MCP server listed under the name Intralinks DealCentre AI.